Benchmark figures about Claude cost levers reflect behavior measured on representative benchmark evals, apart from any figure noted as a practitioner report. Their purpose is to help a developer anticipate the shape of results in a cost-reduction search. They are not a substitute for the app's own numbers, and should always be re-measured on the eval that scores that app's quality.